**Errors that lead to a better second try**

A librarian named Hye-jin built a skill that exports catalogue records. Whenever an option is wrong, her script prints "Error: invalid input" and stops, which leaves the agent with no hint about which option failed.

For scripts bundled in Agent Skills, the error message directly shapes the agent's next attempt, and an opaque one like hers wastes a turn. A helpful message covers three things: what went wrong, what was expected and what to try. If the agent asks for an unsupported export format, the script can respond:

```
Error: --format must be one of: json, csv, table.
       Received: "xml"
```

Here the flag at fault is named, the rejected value is echoed back and the accepted values are listed. Hye-jin can rewrite each failure path in her script along the same lines.